**I'm calling Claude Opus 4.6 on Bedrock from Rust with a bearer token. Where does the token go, and is there anything else the client needs?**

In the Anthropic Rust SDK, the token goes into `.auth(bedrock::Auth::ApiKey(...))` on `bedrock::ClientBuilder`. There is one more requirement for your model: Claude models numbered 4.6 or lower need the `anthropic-version` header set to `bedrock-2023-05-31` on the builder.

```rust
use anthropic::{
    platforms::bedrock,
    types::messages::{MessageCreateParams, MessageParam},
};

#[tokio::main]
async fn main() -> anthropic::Result<()> {
    let client = bedrock::ClientBuilder::from_env()
        .auth(bedrock::Auth::ApiKey("your-bearer-token".into()))
        .region("us-west-2")
        // Required for models numbered 4.6 or lower
        .default_header("anthropic-version", "bedrock-2023-05-31")
        .build()?;

    let params = MessageCreateParams::builder()
        .model("us.anthropic.claude-opus-4-6-v1")
        .max_tokens(1024)
        .messages([MessageParam::user("Hello!")])
        .build();
    let message = client.messages().create(params).await?;
    println!("{}", message.text());
    Ok(())
}
```

This client targets Amazon Bedrock's `bedrock-runtime` endpoint in `us-west-2`, and the bearer token replaces AWS credentials.